**ES256 or RS256: allow exactly one**

To be sure that facts about a signed-in user really come from Anthropic, a back end using Sign in with Claude (beta) checks a signature. ES256 is the algorithm to expect; RS256 applies only to an app that was switched to it. Configure your JWT library for that single choice, because copying the discovery document's whole algorithm list is the wrong setup. The same document points to Anthropic's public keys through its `jwks_uri` field. The signed JWT being checked is the ID token.